The early reachability audit, stage 2 of the attack-surface-analysis skill in the Claude Security plugin for Claude Code, ends with an instruction to Claude: "STOP before you publish or report anything." Vulnerability reports, public patches, and maintainer contact belong to the user. Claude's part finishes with the inventory of early-reachable paths and the findings, which are left for the user to act on.